Landscapers bill for 2.5 hours of labor and 1.75 yards of mulch, so a developer building a garden-services app hesitates over field types. Should quantity be a whole number? Is the bill number a number at all?

Anthropic's invoice extraction example for structured outputs, the Claude Platform feature that makes Claude's response follow a JSON schema, offers a starting point. Written for the Anthropic Python SDK, it types `invoice_number`, `date`, `customer_name` and each line item's `description` as `str`. It types `total_amount`, `quantity` and `unit_price` as `float`.

```python
from pydantic import BaseModel

class LineItem(BaseModel):
    description: str
    quantity: float
    unit_price: float

class Invoice(BaseModel):
    invoice_number: str
    date: str
    total_amount: float
    line_items: list[LineItem]
    customer_name: str
```

The example passes this class to `client.messages.parse` as `output_format=Invoice`, with `model="claude-opus-5-6"` and `max_tokens=4096`, and prints `response.parsed_output`.